`connectDomains` and `resourceDomains` are two fields of `_meta.ui.csp`, the content security policy declaration of an MCP App in Claude. The first names the origins that the app reaches with `fetch`, `XMLHttpRequest`, or a WebSocket. The second names the origins from which the app loads scripts, styles, images, fonts, media, and web workers.

```json
"csp": {
  "connectDomains": ["https://api.example.com"],
  "resourceDomains": ["https://cdn.example.com"]
}
```